**Why the last iteration shows only a few thousand tokens**

A client of the Claude API's beta Messages endpoint that takes the final item of `usage.iterations` as the context size can be badly wrong. A context of roughly 200k tokens may have just been closed while the final item shows a few thousand. That happens when the item has `type: "compaction"`, whose numbers cover only the server-side summarization request and not the context that it summarized. Such an entry is never a valid basis for the context window size, whatever its position. Use the last `message` entry instead.